A temperature experiment needs a Claude model that still honours sampling settings, and the list is short. With requests sent on API version `2023-06-01`, the choices are Sonnet 4.6, Opus 4.6, Haiku 4.5 and Opus 4.5, the last only up to its retirement on 2027-01-22. Applications on Google Cloud Vertex AI or Amazon Bedrock can also use older models still served there, on retirement dates decided by each platform. These models take `temperature`, `top_p` and `top_k` alike.